A biotech cofounder is about to sit down for a full planning process on her company's first program. She wonders what she should have written down before the first session.

Phase 1 (Preparation) of the complete workflow, Skill 9 of the scientific-problem-selection skill in Anthropic's Bio-Research plugin, asks for three kinds of context before starting.

**Background** covers her research field, current position (such as grad student, postdoc or PI), lab expertise and resources, and timeline constraints.

**Starting point** asks whether she has a vague area of interest, a specific problem in mind, an obligation to build on existing work, or a completely fresh start.

**Goals** asks what the project serves: a publication target with journal tier and timeline, a degree requirement such as a thesis chapter, a funding application, a startup foundation or career development. Her answer there is a startup foundation.